Someone who holds only a ticker symbol, domain, LinkedIn URL or name for a company can use any one of them to retrieve that company's employee size, location, revenue, industry and domain, along with other firmographic (company-level) data. Within the RocketReach plugin, listed in the Claude marketplace for Claude Code and Cowork, this lookup is handled by enrich-company.